**Why one reply came with no reasoning at all**

Two prompts go to Claude Opus 5.6 through the Claude API with identical settings. The first asks for a single fact, and Claude reasons briefly or not at all before replying. The second describes a hard-to-trace bug, and Claude works on it at length. The developer changed nothing between the calls: Claude itself determined what each request required. This matching of pre-answer reasoning to the difficulty of the request is called adaptive thinking.